A pharmacy-software vendor is drawing a graph that links each Slack channel to the shared Claude packages it uses. The developer's code reads `agent_id` from attachment events and cannot find the channel, so every edge lacks one end.

The packages are Claude Tag Bundles, and their attachment events in the Activity Feed use a different field. `ccr_agent_proxy_profile_bound` is recorded when a Bundle is attached and `ccr_agent_proxy_profile_unbound` when it is detached. In both, the agent ID (the `cagt_` identifier of the channel or workspace) is in `scope_id`, and the Bundle's `id` is in `profile_id`. An edge is that pair of values.

Attaching a Bundle with the Claude Tag API (beta, Claude Enterprise organizations only) records only `ccr_agent_proxy_profile_bound`, so the code should not wait for a `ccr_agent_updated` event to confirm it.